A grant-writing platform for nonprofits has never specified how hard its model should work. Before moving to Claude Opus 5.5 from an earlier Opus model, the developer asks whether untouched request code will run at the same setting.

It will not. Effort, sent as `output_config.effort` in the Messages API, controls how many tokens Claude spends. Claude Opus 5 and earlier Opus models default to `high`, while Claude Opus 5.5 defaults to `medium`. A request that omits `effort` therefore runs one level lower after the switch.

`medium` is also the recommended start. Claude Opus 5.5 supports all five levels (`low`, `medium`, `high`, `xhigh`, `max`), and the developer should test several on real proposals instead of carrying over old settings. For trials at `xhigh` or `max`, `max_tokens` must be large, since it is a hard limit on thinking plus response text.